**Why would I restart the deployment by hand after correcting my MCP tunnel ID? I thought a Helm upgrade always rolls new pods.**

The upgrade doesn't always replace the pods, so the restart is a required step. On a Helm install of a Claude Enterprise MCP tunnel with a setup-issued server certificate, wait after setup passes until any rollout has ended and this command lists no `Terminating` pod:

```bash
kubectl -n mcp-tunnel get pods -l app.kubernetes.io/component=gateway
```

Only then restart:

```bash
kubectl -n mcp-tunnel rollout restart deployment/mcp-tunnel
```

An install with another name uses that name in place of `mcp-tunnel`. Test the tunnel with a tool call afterward. Research preview tunnels in claude.ai need release 3.0.0 or later for this procedure.